Many characteristics reported only as an impression could have been measured, and simply were not. For that reason, the right response to a subjective finding in a nonconformance report is to ask whether measurement is possible, while making up a number so the finding appears measured is forbidden. Both the prohibition and the question are instructions to Claude from ncr-writeup, a skill in Anthropic's Claude for Manufacturing plugin.